The `subagentStatusLine` setting was removed from Claude Code in version 2.1.323 (November 12, 2026). With the setting gone, subagent rows always use the default look. The removal did not break existing configuration: a settings file that still holds the `subagentStatusLine` key loads as it did before.